**Reviewing a colleague's Claude API latency results. It opens with a quicker setup that costs more per task and shows nothing else. What should I ask for?**

Request the no-extra-cost result next to it. A report that leads with the paid lever (a change that buys speed with money) and leaves that result out hides what the other changes did. Two results belong side by side: the best at no more than today's cost, and the best within your cost limit. Each should show seconds, quality, cost per task and how many runs stand behind it. The first reveals what the changes give with no money added, and the gap between the two is what the extra dollars buy. If one configuration is both, the report should say so.